**Where to allow or block a connector's tools for a role in Claude**

To allow some tools on a connector and block others for the members of one custom role, an admin on a Claude Enterprise plan works in that role's Connectors tab. The Asana connector, for instance, can have some of its tools set to allowed and others set to blocked. Access to connectors and to their individual tools is configured per custom role, and the place to find those roles is Organization settings > Roles.